A logistics company tuning a Claude-based shipment email classifier set aside a third slice of eval cases at the start and has not touched it. The loop has now ended after ten rounds. One teammate suggests scoring all ten variants on the untouched slice to see which does best.

The `/claude-api hillclimb` workflow treats this setup as its optional three-way split, in which a test slice is held back until the loop ends. At that point the slice is run on two versions only: the baseline and the winner. The other variants are left out.

Those two runs supply the headline, the test-score delta between starting point and winning version. This differs from the usual case, where both test numbers are already available from the per-round runs. With a three-way split, the team runs the held-back slice as part of the final report.